**Odd one: Claude Sonnet 5.6 told a user how fast it writes. I sent no system prompt at all. Where did that come from, and can I disable it?**

It comes from the API. For Claude Sonnet 5.6, the Claude API adds a short note to the system prompt giving the model its approximate writing speed, and it does so even when your request includes no system prompt. Claude Sonnet 5.6 might mention that speed or repeat the note in a response.

You can't switch it off, because no request parameter controls it. The note's text isn't billed. It does occupy space, however: it counts toward the context window and toward any task budget that applies to the request.